A business reporter profiling fast-growing software companies needs figures on how quickly one AI coding company expanded and who its customers are. For Cursor, the AI-native coding platform led by co-founder and CEO Michael Truell, Anthropic's Problem Solvers page (claude.com/problem-solvers) supplies them.

By that account, Cursor went in two years from 15 people in a room to 700 people, and it serves over 60% of Fortune 500 companies. The page adds that Cursor worked with Anthropic for most of that period, and that the two companies grew alongside each other, each pushing the other forward. The reporter should attribute the numbers to Anthropic's page and keep its qualifiers: "over" 60%, and "most of" the run, which is less than all of it.